A newly hired fourth-grade teacher spends a Sunday evening looking for something that would let Claude produce materials she can hand out in class. She wants to know where such an add-on would be found and how to recognize one meant for classrooms. One answer is Diffit, which is listed in the plugins section of the Claude marketplace on claude.com, at https://claude.com/marketplace/plugins/diffit. The listing carries the tagline "Quality, classroom-ready resources for anything," which is the listing's own short description of what Diffit offers. The phrase "classroom-ready" matches her goal of getting resources fit for use with students. To proceed, she opens that page and selects the "Add to Claude" link, which opens in a new tab.